Consistency and clarity for AI consumption are the reasons given for writing a Claude skill as verb-first instructions. Phrasings that address the reader, such as "You should do X" and "If you need to do X," are replaced with an objective form like "To accomplish X, do Y." This imperative/infinitive style covers the whole skill, and the rule comes from Step 4 of the skill-creator guide in the plugin-dev plugin of anthropics/claude-plugins-official.